Hannah administers developer tools at a logistics firm. Members can link code-hosting accounts to the company's organization, and she wants only certain ones to be linkable.

Claude Code 2.1.334 added a Git providers setting to Claude Code on the web for this purpose. It lets Owners limit which GitHub organizations and which personal GitHub accounts can be linked to their organization.

Two details decide whether Hannah can use it. The setting is for Owners on Team and Enterprise plans, so she needs that role on one of those plans. It is also off by default, which means the limit does not take effect on its own. An Owner has to turn on the Git providers setting in order to restrict the GitHub organizations and personal accounts that can be linked.